`switchModelsOnFlag` is a Boolean Claude Code setting that decides the response when a safety classifier flags a request. Set to `true`, Claude Code switches to the fallback model and continues. Set to `false`, an interactive session pauses so you can choose between switching models and editing the prompt. Be aware that with `false`, a flagged request ends as an error wherever no dialog can show, such as a `-p` run.

```json
{
  "switchModelsOnFlag": false
}
```